Some services want a key in the query string, and the stock-photo provider used by a greeting-card shop is one of them. The shop's agent on self-hosted Claude Managed Agents puts its secret's variable into the URL, and authentication fails. The provider also accepts the key in an `X-Photo-Key` header.

The secret is an environment variable credential, so the sandbox holds only a placeholder. The egress gateway, the proxy that substitutes the real value, does so only in a request header and never in a URL or a body. By default, the only header is `Authorization`.

The developer moves the key to the header and allows it. Other headers are listed together with `Authorization` in the `egress.swap_header_names` setting, so the list names both `Authorization` and `X-Photo-Key`. For the Compose stack, the same list goes in `CMA_EGRESS__SWAP_HEADER_NAMES` in `.env`.